**Q: I've got a pile of meeting notes and a team presentation tomorrow morning. What can Claude actually do here beyond giving me bullet points?**

Claude Slides can build the deck itself. Share the notes, report or conversation you already have, and Claude outlines, writes and lays out every slide. For example: "Turn these meeting notes into a five-slide deck for my team meeting."

From there you can edit any slide directly on desktop or web, add your own images, and present without leaving Claude. If you need a file, export the deck to PowerPoint or PDF.

Claude Slides is for paid Claude plans that have the deck experience turned on. On Team and Enterprise plans, your admin must also have turned it on.